MCP servers sometimes ask the user to complete a form or to visit a link, and in Claude Code cloud sessions those requests once never reached the user: forms were canceled unseen and link requests went unseen. Two releases addressed this. Version 2.1.316 brought a form card, where the form can be filled in or declined, and version 2.1.317 followed with a link card, where the link can be opened or declined.